A contractor hired by a regional theater company has Claude Console access and has generated several keys there, hoping one will let his script manage Claude in the theater's Slack. None of them will.

The script needs the Claude Tag API, a beta available to Claude Enterprise organizations only, and that API takes an Enterprise Admin API key. A key created in the Claude Console doesn't work. The contractor can't fix this from the Console, because the key is created by the organization's primary owner in claude.ai, on the API settings page at **Organization settings > API** (`https://claude.ai/admin-settings/api-access`).

His request to the primary owner should state two requirements. The key has to belong to the Claude Enterprise organization as a whole, and it needs `read:claude_tag`, `write:claude_tag` or both, depending on whether the script reads, changes or does both.